Tomás is reviewing a design for a warehouse-inventory agent that uses two Claude models. He asks which one touches the tools, and whether the larger one might write directly to his staff.

In Anthropic's advisor strategy, described on April 9, 2026, the roles are separate. The executor, Sonnet or Haiku, runs the task end-to-end: it calls tools, reads results and iterates toward a solution. When it reaches a decision that it can't reasonably solve, it consults Opus, the advisor. Opus accesses the shared context and returns a plan, a correction or a stop signal, and the executor resumes.

The advisor never calls tools and never produces user-facing output; it only gives guidance to the executor. In Tomás's design, a Sonnet 4.6 executor would make every inventory lookup and write every message, while an Opus 4.6 advisor would speak to the executor alone.